`sessions.update`, held by the predefined IAM roles `roles/claude.admin` and `roles/claude.user`, covers several write operations on Claude Models on Google Cloud (Anthropic managed). It authorizes updating a session (`POST /v1/sessions/{session_id}`), sending events (`POST /v1/sessions/{session_id}/events`), and adding, changing or removing session resources. The removal route, `DELETE /v1/sessions/{session_id}/resources/{resource_id}`, is checked against `sessions.update` and not against `sessions.delete`.